**Which content blocks go in which message?**

*New to the Claude API and building my conversation history by hand. I see messages have a list of "blocks", but I keep mixing up which side the tool-related ones belong to.*

A message holds an array of blocks, with types such as `text`, `image`, `tool_use`, and `tool_result`. Sort them by who produced them:

- An `assistant` message carries what the AI generated, including `tool_use` blocks, which are Claude's requests to run a tool.
- A `user` message carries content from the client side, including `tool_result` blocks, which report what a tool returned.

So even though no human typed it, the output of your tool belongs in a `user` message, while the call that triggered it stays in the `assistant` message just before.